The owner of a small bakery, a Max plan subscriber, had set up recurring jobs and several ongoing pieces of work with Claude Sonnet 4.6. He assumed that everything would move to a newer model automatically once the old one was removed. Anthropic warned against that assumption in its claude.com changelog entry dated November 24, 2026. Claude Sonnet 4.6 was due to leave the model selector in chat and Claude Cowork on December 8, 2026 for Free, Pro, Max, and Ultra plans, and the entry said that some chats, tasks, and scheduled tasks would not switch models on their own. Anthropic's instruction was to pick Claude Sonnet 5.5 in each one before December 8, 2026. For the baker, that meant going through his chats, tasks, and scheduled tasks individually and selecting Sonnet 5.5 ahead of that date.